Claude Code, Anthropic's agentic terminal coding tool, pairs its fixes with automated testing, according to the October 6, 2025 article "Optimize code performance quickly." Once it identifies bottlenecks, it automatically creates a step-by-step workflow to generate tests, validate improvements and prevent regressions. It can also write benchmark code to help measure performance improvements. The article's example prompt is:

```
> Optimize this payment processing function and benchmark results
```